The worker host is the wrong machine for the Python script that declares wrapped Model Context Protocol (MCP) tools on a Claude Managed Agents (beta) agent, since it uses your Claude API key, `ANTHROPIC_API_KEY`. Put it wherever agents get created. It opens `streamable_http_client(MCP_SERVER_URL)` and `ClientSession(read, write)` as `mcp_session`, then runs:

```python
await mcp_session.initialize()
listed = await mcp_session.list_tools()
custom_tools = [
    {
        "type": "custom",
        "name": tool.name,
        "description": tool.description or tool.name,
        "input_schema": cast(Any, tool.inputSchema),
    }
    for tool in listed.tools
]
```

Those declarations, which still need a `permission_policy` each, go into `tools` after the `{"type": "agent_toolset_20260401", ...}` entry, together with `name` and `model`, in a call to `client.beta.agents.create()`.